A $300 ceiling was agreed for improving a Claude-powered quiz generator for history teachers, based on five rounds, two reps and 80 cases. After seeing noisy baseline scores, the developer wants four reps and considers editing the config and carrying on.

In an eval hill-climb, where a fixed eval is rerun after each change, the number of rounds N, the reps R and the case count that were presented for approval must be what actually runs. The estimate follows `(N + 1) × R × $X`, with $X the cost of one pass at one rep, so doubling R doubles it. Whenever a later decision about reps or the data split pushes the total above the approved ceiling, the developer raises the overrun with the person who approved the budget before proceeding.